**`docker compose up -d --force-recreate cma-server`**

This command applies a new memory limit to the `cma-server` service of self-hosted Claude Managed Agents:

```bash
docker compose up -d --force-recreate cma-server
docker compose ps cma-server
```

Run it only after sessions are idle and their sandboxes have stopped; otherwise you can interrupt sessions or lose unsaved memories. The terminal must have no `ANTHROPIC_`, `CMA_`, `SSL_CERT_`, or proxy variables set, and the `COMPOSE_FILE` value or `-f` options must match those that started the stack. The second command should report `healthy`.